Evidence-gathering can begin before a nonconformance report (NCR) has been signed off, but work resting on an unapproved finding should stop at the draft stage. Claude for Manufacturing applies this split in its root-cause work: the investigation may continue in draft, while the 8D (eight-discipline report), the pack meant for the customer and the redaction diff are all held back. What decides it is whether the NCR's `approval_state` field reads `approved`. The rule is one of the approval gates in the plugin's `root-cause-capa` skill, published by Anthropic.